Copying source files into a prompt and pasting the answers back has worn thin for the two developers of a crossword-puzzle app. Their code is on GitHub, and they want an agent to work on the real project tree and then submit its changes for review the way a teammate would.

GitHub access in Claude Managed Agents has two parts that map onto those wishes. Repositories can be mounted in the session's sandbox, the environment where the agent's tools and code run, so the puzzle app's files are present where the agent works. For pull requests, the session uses the GitHub MCP server. The mounted repository is where the agent changes the grid-generation code, and the GitHub MCP server is how it handles the pull request that the developers review.